**"Notes on confidentiality" in `matter.md`**

"Notes on confidentiality" is the last section of the `matter.md` template in the ip-legal plugin's matter-workspace skill, found in Anthropic's claude-for-legal repository. A matter's confidentiality level is standard, heightened or clean-team, and this section is for the latter two. Its prompt reads:

```markdown
## Notes on confidentiality

[If heightened or clean-team, describe why. Who may see matter files. Whether cross-matter context is permissible even if globally on.]
```

Cross-matter context refers to the practice-level flag that permits reading files across matter folders.